A newly promoted engineering manager is reading through his department's old comparisons of design options. Each has a tidy table of weighted scores and a winner, and he wonders which step his team tends to leave out and which one deserves the most attention.

The trade-study-report skill in the Claude for Manufacturing plugin gives one answer to both questions. Its reference file, `sensitivity-analysis.md`, calls the sensitivity analysis "the most valuable part, and the most skipped" of a trade study. A trade study is a comparison of options by weighted criteria. The sensitivity analysis varies the weights across a plausible range and checks whether the ranking survives. It matters because the weights are judgment calls, so a table computed at one set of weights does not show how far the winner can be trusted. The skill has Claude run this step every time.